**Q: I passed a bad environment ID while setting up a Slack channel for Claude Tag. What comes back, and what state is the channel left in?**

The beta Claude Tag API returns HTTP 404 with the error code `slack_channel_set_up_environment_not_found` when `settings.environment_id` names no Environment within the organization's reach and the request had set the Slack channel up by then.

The channel is not removed. It stays set up, and every one of its settings is unset. You can find it through the error's details, a `BetaSlackChannelSetUpEnvironmentNotFoundErrorDetails` object whose `slack_channel_id` field holds the identifier of the channel the request set up. That identifier starts with `slch_`.